Customer-owned storage means keeping Sealed Safety Data (prompts, responses, and model reasoning encrypted in Anthropic's format) in a bucket in your own cloud account. The bucket a workspace uses for this is its Safety data bucket. Enterprise Frontier Safeguards (EFS, in beta) requires one. To choose it, open the workspace's Data retention page in the Claude Console and select the bucket under **Sealed Safety Data storage**.